Librarians order new titles through an assistant whose `place_order` tool is a strict tool. The developer turned on `eager_input_streaming` to animate the order filling in, but the list often lands in big chunks or in one piece.

This is expected on the Claude API. Fine-grained tool streaming sends tool input without server-side buffering, yet it does not promise small fragments for a strict tool. Such input can arrive in larger parts, or all at once at the end of the call.

A second behavior matters more for orders: the call's block can stay open with its input cut short. The assistant therefore follows two rules. It runs `place_order` only when the response's stop reason is `tool_use`, and it never sends an open block back in the next request.